The custom-tool mock in Anthropic's launch-your-agent Claude Code skill imitates a connector by defining a `custom` tool on the agent with a realistic `input_schema`. When the agent, built on Claude Managed Agents, calls that tool, the call surfaces as `requires_action`. It is answered in-session with a stubbed `user.custom_tool_result`, for example:

```json
{"ok": true, "id": "mock_123"}
```

Swapping to the real connector means replacing the custom tool with the real `mcp_toolset` entry.